Auto mode in Claude Desktop on an LLM gateway can lose the model provider's review without telling the user. No message appears and work continues when the `tool_use` IDs are rewritten or when the provider answers that it couldn't run the review this time. Claude Code's built-in safety check reviews the actions until that check ends. Claude Desktop 18.57950.2 and later has an exception: where the provider refused to judge a call or found the conversation too long, Claude Code refuses an edit or a file command such as `touch` in the working directories, and asks nobody.